The Conviso MCP Server, which connects Model Context Protocol (MCP) clients to the Conviso Platform, splits its write tools into two forms. One is a generic mutation engine, where a mutation is an operation that changes data. The engine is allowlisted and has three operations: list, describe and execute. The other form is a set of curated shortcuts for the most common writes, such as changing the status of an issue.